Direct application is the route to zero data retention (ZDR) in which a company's customers, its end customers, apply to Anthropic themselves. It is relevant only if Anthropic told the company that its end customers apply this way. The company then follows "Let end customers apply for zero data retention" and doesn't check eligibility itself. On Amazon Bedrock, these end customers become eligible only once Anthropic approves them, so the company sends each of them an enrollment link and checks for approval.